`SessionStore` is an adapter in the Claude Agent SDK, available in TypeScript and Python, that mirrors session transcripts to a backend you run: an object store, a key-value store, or a database. Without one, the SDK keeps transcripts as JSONL files under `~/.claude/projects/` on the local filesystem of the machine that ran the session. With one attached, a session created on one host can be resumed on a different host, provided that the second host runs from a working directory matching the first one's.